**A curl command to archive a service account**

*Can someone paste a curl example for archiving a service account with the Claude API? I'm not sure what goes in the body.*

Nothing goes in the body. The beta Archive Service Account endpoint takes an empty POST, with the account's ID in the URL:

```bash
curl https://api.anthropic.com/v1/organizations/service_accounts/$SERVICE_ACCOUNT_ID/archive \
    -X POST \
    -H 'Content-Length: 0' \
    -H 'anthropic-version: 2026-10-21' \
    -H "Authorization: Bearer $ANTHROPIC_API_KEY"
```

Don't be misled by the variable name `$ANTHROPIC_API_KEY`. The Bearer value must be an OAuth access token with the `org:admin` scope, obtained from `ant auth login --scope org:admin` or a workload identity federation rule. Admin API keys are not accepted here.